**Q: I'm new to this API and a bit lost. When I delete a chat file with the Compliance API, do I pass the filename somewhere, or what identifies the file?**

The file is identified by its ID, not its name. In the Claude API's Compliance API, the Delete file endpoint is `DELETE /v1/compliance/apps/chats/files/{claude_file_id}`, and it takes a single path parameter, `claude_file_id`. That value is a string holding the file's tagged ID, which looks like `claude_file_abc123`. It goes directly into the URL:

```
DELETE /v1/compliance/apps/chats/files/claude_file_abc123
```

Be careful about which ID you insert, because this call permanently deletes that file and cannot be undone.